**Form mode and URL mode: what an MCP client declares**

A Model Context Protocol (MCP) client that supports elicitation from the server can declare form mode alone or form mode together with URL mode. In schema version 2026-07-28, an empty object as the capability's value implies form mode only, so URL mode is not included in it. Listing the `form` and `url` sub-fields covers both. The `ClientCapabilities` field that carries this choice is `elicitation`:

```json
{
  "elicitation": {
    "form": {},
    "url": {}
  }
}
```